# Questions about tool inputs in Claude Code plugin eval mocks

These answers apply to mocked MCP tools in suites run with `claude plugin eval`, where a `<tool>.md` file under `mocks/<server>/` answers one tool.

**Why did a run show `aborted` with a score of 0?**
A tool call may have broken the mock's `expect` guard. That optional key maps dotted input paths to a type name such as `number` or `array`, a `/regex/`, a literal, or a list of allowed literals. The report names the server, the tool and the reason.

**Why does a case with `/^(draft|final)$/` score 0 before Claude does anything?**
The pattern has a group and an alternation, both outside the small regex dialect that Claude Code verifies at suite load. The case doesn't load, and its error names the pattern. Write the list `[draft, final]` instead. Backreferences, lookaround and any flag other than `i` or `s` fail the same way.

**Which patterns are accepted?**
Literal characters, `.`, escapes such as `\d` and classes such as `[a-z]` all work, with optional `^` at the start and `$` at the end. Each of `*`, `+`, `?` and `{m,n}` must follow a single character, escape or class. The pattern `/^[a-z]{2,5}-\d+$/i` qualifies.

**Why was a long value rejected when it fits the pattern?**
A pattern only checks values up to a maximum length, and a longer value is treated as a violation. Begin the pattern with `^` to raise the limit, and use few quantifiers, since they can lower it.

**How does a mocked tool get its real input schema?**
Place `_tools.json`, a saved `tools/list` response from the real server, in the server's mock directory. It replaces the permissive placeholder with the real descriptions and input schemas.